Staff at a game studio on Claude Enterprise use claude.ai projects in two styles. Some keep folders of related chats, while others run a single long conversation in which Claude hands out work. The developer of the studio's admin console expects to need two separate integrations.

One is enough. A classic project bundles chats. In the new projects experience, a project is one ongoing conversation in which Claude coordinates related work and starts a thread for each task. The Compliance API's project endpoints return both kinds in one list and with the same fields, so the console can call List projects, page through the results and parse every entry the same way.

The `is_coordinated` field identifies which kind each entry is. Reading the list requires a Compliance Access Key with the `read:compliance_user_data` scope.